**My tool type is `web_fetch_20260209`. Can I add a flag to skip cached copies of a page?**

Not on that version. The flag is `use_cache`, and Claude's web fetch tool supports it from `web_fetch_20260309` onward, which includes `web_fetch_20260318`. Change the type and set the flag to `false` to get fresh content:

```json
{
  "tools": [
    {
      "type": "web_fetch_20260309",
      "name": "web_fetch",
      "use_cache": false
    }
  ]
}
```

You keep dynamic filtering (Claude running code to filter fetched content) after the switch. Uncached fetches take longer, so use them when a user explicitly wants fresh content or the page changes rapidly. On Microsoft Foundry, deployments hosted on Azure support only `web_fetch_20250910`, so cache bypass isn't available there.